**Is it fine to block just `DELETE` or one admin path on a host in Claude Tag, rather than the entire host?**

You can, but a full-host block is the better choice wherever it's workable. A partial block entry has two weaknesses. The service may expose that same action under a different method or path, which makes the block less reliable. Also, Agent Proxy decrypts traffic to the unblocked remainder of the host, as it would for an allow entry, and some tools can fail as a result. In the Claude Tag API (beta, Claude Enterprise organizations only), a new block entry defaults to every port, method and path:

```json
{"match": {"hosts": ["api.example.com"]}, "action": {"type": "block"}}
```